Requests from people who never picked a workspace can end up retained in a Claude Platform organization that otherwise uses legacy zero data retention (Legacy ZDR). The cause is the placement of a customer-managed encryption key (CMEK). Retention can't be switched off in a workspace that has a key, and no exception exists for those requests when the key sits on the default workspace.